**The issuer setting to leave fixed after resources exist**

When someone signed in through an identity provider creates a resource on a self-hosted Claude Managed Agents server, the recorded creator includes the label you gave that provider. The same label shows up in log lines. Since it forms part of each creator record, settle on it before anyone starts creating resources and keep it afterward. That label is the `name` field of the provider's entry under `auth.issuers`, for example `name: okta`.